`platform-efs-attestation-2026-11-05` is the beta required by both Claude API requests that retrieve Anthropic's zero data retention (ZDR) eligibility list, the file for checking which of a company's customers qualify for ZDR. The SDK and the CLI send it for you. The first request finds the newest version, and the second downloads that version's file. The first looks like this in the Python SDK:

```python
client = anthropic.Anthropic()

page = client.beta.user_profiles.eligibility_lists.list(
    policy="efs_edc_20261119",
    limit=1,
)
```

Each entry in `data` has `type` (`eligibility_list`), `id`, `policy`, `file.size_bytes`, `file.sha256`, and `created_at`.